**Storage problems and account problems in Claude Code sign-in**

A failed login in Claude Code does not always mean that the account is at fault. Sometimes the login simply has nowhere to be stored, and that case has a different remedy.

Consider a user whose home directory is on a network filesystem, which puts the Claude Code configuration directory there too. If the filesystem fills up, or the user's quota on it runs out, Claude Code is unable to save a fresh or renewed login to `.credentials.json`, its plaintext credentials file. That is why `API Error: 401` on such a setup calls for a look at free space and quota.

Versions before v2.1.318 had an added hazard. Saving the login file to a full network filesystem could leave an empty file in place of a stored login that was still valid, and subsequent commands reported `Not logged in`.

The user can repair the storage problem alone. Remove unneeded files from the filesystem containing `~/.claude`, or containing the directory named in `CLAUDE_CONFIG_DIR` when that variable is set. Then authenticate again, with `/login` at the Claude Code prompt or `claude auth login` in the shell.

Account problems go elsewhere. A login loop, an unrecognized subscription, or a disabled organization concerns the account and not the install, so the step to take is contacting Anthropic support. The "How to get support" article on support.claude.com explains the procedure.

For a problem that remains unresolved while sessions still start, the `/feedback` command inside Claude Code reports it.